**Letting a host skip per-call confirmation**

A host application such as Claude for Desktop might run a read-only tool without prompting the user before every call, provided it knows how the tool behaves. A Model Context Protocol (MCP) server can signal that a tool does nothing but read, and that it reads from an external service, through tool annotations. One limit applies: the signal is a hint and guarantees nothing about the tool. For that reason, a host should act on annotations only when they come from a server that it trusts.